A financial-analysis agent on the Claude API had already run server tools when the model refused partway through. The retry logic resent the original body to another model with the refusal's token and got a 400:

```text
fallback_credit_token: this token must be redeemed by continuing the partial response (append the assistant content from the refusal)
```

Under fallback credit, a beta enabled with `fallback-credit-2026-07-01`, a retry takes one of two forms: the original request resent, or the request with the partial response appended. This error says that server tools ran before the refusal, so the second form is required.

The developer appends the refusal's assistant content as an assistant message and sends it with the token. If the request also set an output format or forced a tool, neither form can redeem the token.